# How to convert multi-turn and streaming completions for `anthropic` Python SDK 1.x

SDK 1.x drops Text Completions, so older Python code moves to the Messages API. This procedure handles a prompt with instructions, several turns and a stop sequence.

**Split the prompt string.** Take this 0.x prompt:

```python
prompt = (
    f"Answer briefly.{HUMAN_PROMPT} Name a color."
    f"{AI_PROMPT} Blue.{HUMAN_PROMPT} Name another.{AI_PROMPT}"
)
```

The instruction ahead of the first `HUMAN_PROMPT` moves into `system=`. Each `HUMAN_PROMPT` turn is written as a `user` message and each `AI_PROMPT` turn as an `assistant` message, in the same alternating order.

**Map the parameters.** Put the value of `max_tokens_to_sample=` into `max_tokens=`. Keep `stop_sequences=` under its existing name.

```python
message = client.messages.create(
    model="claude-opus-5-6",
    max_tokens=256,
    system="Answer briefly.",
    stop_sequences=["END"],
    messages=[
        {"role": "user", "content": "Name a color."},
        {"role": "assistant", "content": "Blue."},
        {"role": "user", "content": "Name another."},
    ],
)
text = "".join(b.text for b in message.content if b.type == "text")
```

**Collect the reply.** The last line stands in for `completion.completion`: it filters `message.content` to text blocks and concatenates them.

**Update stop handling.** Checks for the `stop_reason` values `"max_tokens"` and `"stop_sequence"` still apply. Add `"end_turn"`, which is what the Messages API uses for a normal finish.

**Convert streaming calls.** Where the old call passed `stream=True`, use `client.messages.stream(...)` with the ported arguments instead, and read the text from its `text_stream`.